**Q: How does my client find out what an MCP server supports?**

Send `server/discover`. In Model Context Protocol (MCP) version `2026-07-28`, servers advertise their supported protocol versions and capabilities through this request. It is mandatory for servers, so every server must implement it. Clients may send it before any other request:

```json
{
  "jsonrpc": "2.0",
  "id": 1,
  "method": "server/discover",
  "params": {
    "_meta": {
      "io.modelcontextprotocol/protocolVersion": "2026-07-28",
      "io.modelcontextprotocol/clientInfo": {
        "name": "example-client",
        "version": "1.0.0"
      },
      "io.modelcontextprotocol/clientCapabilities": {
        "elicitation": {}
      }
    }
  }
}
```

The response lists the versions in a `supportedVersions` array. It is typically cacheable, so a client can reuse it and skip repeating discovery for every request.